**Q: Doesn't retrying failed Claude tasks mean paying twice? I can't see how that beats running `high` effort once.**

Only the failures get a second attempt. You run every task at a lower effort level first, check the outcomes, and send just the ones that failed back through at higher effort. Everything that passed the first time is billed once at the cheaper setting. In Anthropic's tests on the Claude Platform, this came to about 40% less than running everything at `high`, and the pass rate was the same or slightly better. What you give up is time on part of the workload: tasks that fail wait for a second attempt before they finish.